**Q: Is there anything in the Claude marketplace for working with Google Analytics 4?**

Yes. Google Analytics Skills – Automations.app is a plugin in the Claude marketplace, made by Automations.app. It provides 12 skills for GA4, which is short for Google Analytics 4. Those skills cover traffic and attribution, key events, funnels, ecommerce, tagging audits, report QA, the Data API and BigQuery reconciliation. Each skill has its own name, such as `ga4-ecommerce-reporting` for purchases, checkout, products and revenue, or `ga4-campaign-tagging-audit` for reviewing existing URLs and drafting a consistent UTM scheme.